A developer writing the executor for a spreadsheet automation product looks inside each call's input for a field saying which action to perform. The lookup finds nothing, and every click is dropped.

In `computer_toolset_20260801`, the computer use toolset that gives Claude desktop control, there is no `action` field. Each action is a member tool of its own. The `tool_use` block's `name` is the member, the block carries `"toolset_name": "computer"`, and `input` holds only that member's parameters. A shift+click, which can extend a selection, looks like this:

```json
{
  "type": "tool_use",
  "id": "toolu_01Qg8m3XqC5aRy7tD2eS4jUg",
  "name": "left_click",
  "toolset_name": "computer",
  "input": { "coordinate": [500, 300], "text": "shift" }
}
```

The executor should identify the action from `toolset_name` and `name`, then read `coordinate` and `text` from `input`.